**Telling one failed invitation from another**

Every failure in Lucía's bulk onboarding job is logged as "400 Bad Request." She cannot tell a duplicate address from a blocked domain, so she investigates each one by hand.

The job calls the Claude API's Create Invite endpoint, `POST /v1/organizations/invites`, which reports the specific reason as the value of `error.details.error_code` in the response body. These codes come with HTTP status 400:

- `already_member`
- `cannot_invite_emails_with_unverified_domains`
- `email_domain_not_allowed`
- `invite_already_exists`
- `org_member_limit_exceeded`
- `rbac_group_grants_owner_access`
- `rbac_group_owner_access_unconfirmed`

One code is the exception: `sandbox_egress_restricted` comes with HTTP status 403. Lucía changes her job to log `error.details.error_code` for both statuses and to branch on its value. She also keeps a fallback branch, because the endpoint can return the API's general HTTP errors as well.